"We prioritize reliability in enterprise workflows," said Sherif Mansour, Atlassian's Head of AI, in explaining the company's model choice for work where errors cost the most. Three qualities stood out for Atlassian's reasoning tiers: consistent instruction-following, strong long-context handling and dependable tool orchestration. Anthropic's Atlassian case study reports that Claude was the model showing them. Mansour's view, given for the Claude models as a group with no version specified, was that they follow complex instructions more consistently and handle more context without losing important details.